A self-built summarizer sends its summary to the Claude API as an ordinary message of the developer's own, with no use of the beta compaction features. It is the right pick when the developer already runs one and it replaces the whole history with the summary. It is able to keep recent turns word for word, but on Claude models with preserved thinking, the thinking in those kept turns fails the prefix check.